`claude plugin validate` is a command in Claude Code, Anthropic's command-line coding tool, that catches a plugin's syntax and schema errors before you push. Running it is optional when you prepare a plugin for the Claude plugin directory. Open a terminal in the folder that contains your plugin folder and run:

```bash
claude plugin validate ./your-plugin
```

A plugin with no problems prints `✔ Validation passed`. Otherwise the output lists each error or warning with the file and field it's in. Fix those and run the command again.